A security reviewer on macOS sees this rule in Anthropic Sandbox Runtime (srt) and assumes it permits writing only to entries directly inside `/work`, since `*` does not match `/`:

```json
{
  "filesystem": {
    "allowWrite": ["/work/*"]
  }
}
```

There is a gap she should know about. srt reads such an entry as a pattern and also as the path it spells when that path exists. On macOS, an allow that is also the name of a path allows everything beneath that path, while the pattern allows only what it matches.

A command can create a folder named `*` in `/work`, or rename one to that. From the next command on, it can write everything in that folder. Under `allowRead`, it can read everything in it, whatever a `denyRead` pattern covers there.